**Self-test: can this hill-climb round be trusted?**

Each question concerns a round of the claude-api skill's `/claude-api hillclimb` loop, where one variant of an app is scored on a fixed eval. Results appear in a status table and in an HTML report from either the full viewer (`build-report.mjs`) or the lite builder (`build-report-lite.mjs`).

**1. An eval has 80 cases, and the lite report lists 52 for the newest variant. What is a likely cause?**
The report was built while the runner was still appending results. Lite signals this only through the lower count, whereas the full viewer adds a partial `N/M cases` badge. Rebuild once the runner has exited, and don't publish the partial version.

**2. The spot-checks from Step 0.5, a prerequisite of the loop, passed before round 1. Are they finished?**
No. They are repeated on every new round's row, in the status table and, with the full viewer, in the Summary tab. Each metric and perf column must be present, plausible and consistent with the round's change.

**3. Round 4 shows a cost of `$0.00`. Is that a saving?**
It is a runner bug. So is a `0.0s` latency, and so are rows lacking the `usage` or `latency_s` fields behind those numbers.

**4. A change predicted more tool calls, yet that column stayed flat. Is that a finding?**
A column that fails to move as the change predicts also counts as a runner bug, not a result.

**5. How is trace formatting verified in each report?**
In the full viewer, open one transcript and confirm that it appears as separate turn cards instead of one text blob. In lite, open a linked trace file and confirm that it holds a JSON list of `{role, content}` turns.